A game studio's script search shortens its vectors in a nightly job, and the reviewer asks what happens if a row is all zeros when the job divides by its length.

The vectors are `voyage-code-4` embeddings from Voyage AI, a third-party provider (Anthropic offers no embedding model). They are Matryoshka embeddings, holding coarse-to-fine representations, so they can be cut from the default 1024 dimensions to the leading 256 and then normalized again. In Python with NumPy, the job slices the columns, computes each row's Euclidean norm, and checks for a zero norm before dividing. A zero raises a `ValueError`, which prevents division by zero.

```python
import numpy as np
import voyageai

vo = voyageai.Client()
embd = vo.embed(["Sample text 1", "Sample text 2"], model="voyage-code-4").embeddings

v = np.array(embd)[:, :256]
row_norms = np.linalg.norm(v, axis=1, keepdims=True)
if np.any(row_norms == 0):
    raise ValueError("Cannot normalize rows with a norm of zero.")
resized_embd = (v / row_norms).tolist()
```